**If I create our customer-owned storage bucket in a particular region, Claude inference for that workspace runs there too, right?**

No. With customer-owned storage in Enterprise Frontier Safeguards (beta), a workspace's Sealed Safety Data goes to a bucket in your own cloud account, and the bucket's region controls one thing about location: where your cloud provider stores the bucket's objects. It has no effect on where model inference runs, and it doesn't change where Anthropic processes your data.

For a Google Cloud Storage bucket, Anthropic reads and writes from `us-east5`, which is why it recommends that region. Picking another supported region moves the stored objects and can affect your network transfer costs.